**Q: Any short video on finishing a draft with Claude inside Word?**

Claude Academy has one. The tutorial is titled "Claude for Word: Turn a draft into a finished document with Claude", and it runs 7 minutes. It covers Claude for Word, the product in which Claude works with you directly in your document, and it shows how to take a rough draft and turn it into a polished, finished document without leaving Word. You can find the video at https://academy.claude.com/tutorials/claude-for-word-turn-a-draft-into-a-finished-document.